`otlp_endpoint`, the OpenTelemetry collector address for Claude for M365 (the Claude add-ins for Excel, PowerPoint, Word, and Outlook), is refused when it is malformed. The add-in rejects a value that is not a valid URL, and a space in or just after the host name makes it invalid. It rejects any scheme other than `https://` or `http://`, which occurs when a host name and port omit `https://` and the browser reads the host name as the scheme. It also rejects an address that leads to the add-in's own server, the result of omitting `https://` or leaving a stray space after `https:`.